Legacy ZDR, Anthropic's legacy zero data retention arrangement for the Claude API, does not cover data processed by third-party websites, tools, or other integrations. Some of those services may have similar offerings, so review the data handling practices of each one. Flagged content and legal holds are also excluded. They fall under Anthropic's rules on retention regardless of arrangement.